**Q: Our AWS account hasn't been given the newest Claude models yet. What does Claude Code do when the new default isn't there?**

It depends on the provider. Claude Code 2.1.354, the release that added Claude Opus 5.6 and Claude Sonnet 5.6, changed three providers to switch to an older Opus or Sonnet when your account lacks the new one: Claude Platform on AWS, Amazon Bedrock (Mantle), and Claude Models on Google Cloud (Anthropic managed).

The same release changed the `enforceAvailableModels` setting. When your list of models allows the previous default model but not the new one, Claude Code now keeps the previous default. Before 2.1.354, it took the first entry in the list.